"Usually we do X, but sometimes Y" describes an exception to the normal way a business process runs, and Anthropic's Operations plugin calls this the most valuable part to document. The claim appears in the tip "Include the exceptions", one of three tips for users of the `/process-doc` skill in the GitHub repository anthropics/knowledge-work-plugins.